# Code review: a Claude Code launch script on the Anthropic API

The author wants sessions with extended thinking (Claude's reasoning before a response) off, no `[1m]` entries in the model picker, and compaction at 500K tokens.

```bash
export MAX_THINKING_TOKENS=0
export CLAUDE_CODE_DISABLE_1M_CONTEXT=1
claude --model sonnet --autocompact 500k
```

**Comment 1: the alias defeats the thinking setting.** On the Anthropic API, `sonnet` resolves to Sonnet 5.6. Thinking cannot be turned off on Sonnet 5.5 and later, nor on Opus 5.5 and later, Haiku 5.5, or the Fable models; for those, only the effort level changes how much they think. Name a model that allows it by ID: `claude-sonnet-5`, `claude-opus-5`, and `claude-haiku-4-5` are examples.

**Comment 2: line 2 does more than clean up the picker.** `CLAUDE_CODE_DISABLE_1M_CONTEXT=1` removes the `[1m]` variants, and it also makes Claude Code treat models that default to the 1M window, including Sonnet 5 and later, as having a 200K window.

**Comment 3: `500k` cannot take effect.** Claude Code caps the auto-compact window at the model's context window, which line 2 holds at 200K. With auto-compaction on, the session compacts at 200K regardless of the flag. With auto-compaction off, it stops at 200K with the context-limit error.

The picker goal and the 500K goal conflict. If the 200K hold is kept, the script becomes:

```bash
export MAX_THINKING_TOKENS=0
export CLAUDE_CODE_DISABLE_1M_CONTEXT=1
claude --model claude-sonnet-5
```

The variable on line 2 could also live in a settings file instead of the shell.